`W3CTraceContextPropagator().inject(...)` links Claude API spans to your OpenTelemetry trace when TypeScript code calls the API without the Anthropic SDK, over raw HTTP or through another client. It writes the active span's trace context into the request headers. Its arguments are `context.active()`, the `headers` to be sent with the request, and `defaultTextMapSetter`. The packages involved are `@opentelemetry/core` and `@opentelemetry/api`.

```typescript
new W3CTraceContextPropagator().inject(context.active(), headers, defaultTextMapSetter);
```